Your latest completed daily re-read of Security posture activities (the once-a-day, 15-day read of the Compliance API Activity Feed) started on October 30 at 02:00. Which deduplication entries can go? Only those you stored before October 14 at 02:00, more than 16 days ahead of that recorded start. The comparison uses the time at which the integration stored the entry. Everything newer stays in the list of stored `id` values.